The Code of Conduct for anthropics/claude-code-action, Anthropic's GitHub repository for Claude Code Action, applies within all community spaces. It also applies when an individual is officially representing the community in public spaces. The document gives three examples of such representation: using an official e-mail address, posting via an official social media account, and acting as an appointed representative at an online or offline event.